**Q: Say I ask "who is Greg?" or "what does P0 mean?" and the productivity plugin has never stored it. What is Claude meant to do?**

It is meant to say that it doesn't know and ask you. For questions of the form "who is X" or "what does X mean", the memory-management skill in Anthropic's productivity plugin gives Claude an order to follow. Claude checks `CLAUDE.md`, the short working-memory file, first. It then checks the `memory/` directory for full detail. If nothing is found in either place, the skill supplies the wording for the reply: "I don't know what X means yet. Can you tell me?"